**Q: I run Claude Code from a script with `claude -p` and the sandbox turned on. Some runs can't reach certain sites. Where can I see which ones were blocked?**

Look in `permission_denials`. Claude Code 2.1.361 (January 6, 2027) changed `claude -p` to list the sites that the sandbox blocked there. If a scripted run comes back incomplete and you suspect that the sandbox stopped a command from reaching a site, `permission_denials` shows the blocked sites, so you don't have to guess.

Because this listing arrived in 2.1.361, confirm the version on the machine that runs your script:

```bash
claude --version
```